A team running a language-tutoring app added a beta header months ago to investigate why their prompt cache kept missing, and now they are cleaning up their request builder. They want to know whether that header still has to go out with every call.

It doesn't. Cache diagnostics left beta on the Claude API on September 23, 2026, so the `cache-diagnosis-2026-04-07` beta header is no longer required. A Messages request opts in by including the `diagnostics` object. On the first turn of a conversation, that part of the request body looks like this:

```json
"diagnostics": {"previous_message_id": null}
```

The cleanup isn't urgent, because requests that still send the header work as before. The tutoring team can drop the header whenever convenient and keep the `diagnostics` object on the requests they want diagnosed.